**Q: How does Claude for Manufacturing verify an Infor M3 connection? Anything it can't get from M3?**

The plugin's `onboarding` skill tests the Infor M3 connector with the call `MNS150MI_GetUserData_CurrentUser`. Claude is then to read back the company, division, facility and warehouse that the call returns, along with the calls listed in the plugin's `shared/erp-connectors.md` file that answer. Two kinds of data are out of reach through M3: the plugin cannot get standard cost or quote history from it. The skill has Claude state that limitation once, at this point in the Systems step of the interview.